A reporter covering fast-growing tech firms needs one example of a company whose headcount jumped in a short time, along with a founder's view of why such growth is happening.

Cursor, the AI coding platform, fits the brief. In his Q&A with Anthropic, co-founder Michael Truell said: "Two years ago, we were 15 people in a room, and now we're 700 people and serve over 60% of the Fortune 500." His explanation was that it was a great time to be working on a company, because a whole new set of companies had been made possible that have "different business physics." He also said the team recognized how special and historically unprecedented this was. The reporter attributes the figures to Truell and presents them as true at the time of the interview.